A small publisher checks long fantasy series for continuity errors, such as a character whose eye color changes between books. With Claude Haiku 4.5, the developer had to slice the manuscripts into pieces, and contradictions that spanned two pieces went unnoticed.

Moving to Claude Haiku 5.5 on the Claude API raises both ceilings. The context window is 1M tokens, up from 200k on Claude Haiku 4.5. Output can reach 128k tokens, up from 64k. More of the series fits into a single request, and the list of errors that comes back can be longer.

Neither increase requires a code change, and existing `max_tokens` values remain valid, though thinking tokens count toward them. The developer should check cost before sending very large requests, because long prompts on Claude Haiku 5.5 are billed at higher prices under long context pricing.